On third-party (3P) deployments, the Microsoft 365 connector built into Claude Desktop has a field named `scope`. The set of values that this field accepted grew on 2026-06-25, with v1.15962.0 of the app. An administrator configuring the connector on that version could enter one more scope there, spelled exactly `MailboxSettings.Read`.